**Q: Mocking the Compliance API local session routes for unit tests. What should each return for an unknown ID, and for junk like an empty-looking or truncated string?**

Two routes in the Claude Compliance API take a local session ID (a session run on a user's machine), and they behave the same way:

```text
GET /v1/compliance/apps/sessions/local/{session_id}
GET /v1/compliance/apps/sessions/local/{session_id}/messages
```

For an ID that matches no readable local session, have both return 404 with this body:

```json
{
  "error": {
    "type": "not_found_error",
    "message": "Local session not found."
  }
}
```

An ID that isn't a well-formed `clls_` identifier never produces that 404. It gets 400 Bad Request, so your junk fixtures should assert 400, and the code under test should fix the request before resending.